Four meeting types each receive the same three-part treatment of purpose, format and facilitation tips: stand-ups (daily syncs), sprint or iteration planning, retrospectives, and stakeholder reviews or demos. A product manager who is preparing to lead any of them will find this guidance under Meeting Facilitation in the stakeholder-update skill, one of the skills included in Anthropic's product-management plugin.